Keeping Claude from performing a particular Microsoft 365 write action takes an explicit setting, because a default block left untouched won't last. In Team and Enterprise organizations that added the connector before November 9, 2026, such tools switch on with Needs approval on or after December 9, 2026. There are two exceptions: a connector that is blocked as a whole, and an organization with HIPAA enabled. In other cases, the admin needs to choose Blocked for that write tool in the Microsoft 365 connector.